"Did Claude answer that message or not?" wonders the developer of a restaurant-reservation agent after a failed turn, worried that Claude might have asked for the same booking twice. The agent uses message threads, the Claude Messages API beta (header `message-threads-2026-08-12`) in which the server holds the conversation and later requests send only new messages. Five thread error codes settle the question: `thread_not_found`, `thread_fingerprint_mismatch`, `thread_already_continued`, `thread_continue_in_flight` and `thread_unsupported_request`. All of them are returned before the model runs. The rejected request used no tokens, produced no reply, and left the stored thread unchanged. What remains is the fix for the particular code. For instance, `thread_not_found` calls for replaying the full conversation in a new create request, while `thread_unsupported_request` calls for removing the unsupported feature or sending without `thread`.